**How to Automate a Development-Test Loop the Way Ramp Does with Claude Code**

The development-test loop is the repetitive cycle of writing code, creating tests and fixing errors. Ramp, a financial operations platform, automates it with Claude Code, an AI coding assistant. The steps below follow Ramp's approach as Anthropic's customer story on the company describes it.

1. **Treat Claude Code as a command-line tool.** It can be invoked through the terminal, and it processes standard input/output streams much as traditional developer tools do. Ramp's test automation rests on this property.

2. **Pipe data between Claude Code and the testing framework.** Ramp developed extensions that connect the two through the command-line interface. Its engineers pipe inputs and outputs in both directions and build custom abstractions that automate the cycle.

3. **Leave the failures to Claude Code.** In Ramp's workflow, Claude Code analyzes test failures independently, makes the necessary code adjustments and runs the tests again. It repeats this until everything passes, working through familiar interfaces that fit Ramp's existing development environment.

4. **Run other tasks in parallel.** Ramp's developers keep multiple Claude Code sessions going at the same time on the same codebase, with each session handling a different task. According to the customer story, this parallel processing eliminates wait time and significantly increases throughput.

The first two steps are setup that Ramp's engineers built themselves, the third is work that Claude Code carries out on its own, and the fourth is a habit of Ramp's developers that applies to tasks beyond testing.